A frontend engineer's task tracker turns sluggish once a team's backlog grows, and the search box fires on every keystroke. The Canopy build plan, written for a JIRA-like app in Anthropic's archived `riv2025-long-horizon-coding-agent-demo` repository, lists performance measures that cover both complaints.

For search, the input is debounced by 200ms. For very long backlogs, the list is virtualized with `react-window` if it holds more than 100 items. Large lists are paginated if needed, though the plan notes that the board is unlikely to need it.

The remaining guidance is to use React Query for caching, background refetching and optimistic updates, to memoize expensive calculations such as sprint velocity, and to lazy load heavy components such as charts. Among the plan's success criteria, views are expected to switch in under 200ms.